Advanced Techniques is a category of the Claude Cookbooks (GitHub repository anthropics/claude-cookbooks). Among its recipes are Upload PDFs to Claude, which parses PDFs and passes them as text; Automated evaluations, which uses Claude to automate the prompt evaluation process; Enable JSON mode, for consistent JSON output; Create a moderation filter, which uses Claude to build a content moderation filter for an application; and Prompt caching, which teaches techniques for efficient prompt caching.